Building a web app, prototyping, creating a financial or sales forecast, and building dashboards with dozens of tools are the complex jobs that Anthropic lists as things a user can delegate to its proactive agent. Simple administrative work, with meeting scheduling as the example, can be handed over as well. The app that takes on this range of tasks is Claude Duet, designed around Claude Opus 5.5.